A substitute picks up a lesson packet ten minutes before class. She dreads finding a worksheet item the plan never mentions, or a plan that refers to a number line she can't locate.

The `k12-lesson-differentiation` skill for Claude for Teachers is written to prevent both. Its content lives in `differentiation.json`, and nothing students read or use belongs on a page unless it is in that file, decoration aside. If Claude added something while designing, the skill tells it to put that into `differentiation.json` and the plan first. Everything a worksheet uses should be named in the plan. A number line the plan talks about must be there to see, either in the Claude Doc or on "Teacher figures", the Design canvas page for graphics the teacher projects.